**Q: How do I install the TypeScript LSP thing for Claude Code?**

In a terminal, launch Claude Code first:

```shell
claude
```

Then type this at the Claude Code prompt, not at your shell prompt:

```shell
/plugin install typescript-lsp@claude-plugins-official
```

That installs the TypeScript code intelligence plugin from the official marketplace. It connects Claude to a language server so it can jump to definitions, find references, and surface type errors. The terminal is not the only route: you can also install code intelligence plugins in the VS Code extension or the desktop app.

Two prerequisites apply. The TypeScript language server binary must be on your machine, and installing from the official marketplace needs network access to GitHub, which hosts it.